University policies can apply to Claude for Education, the commercial Anthropic product that users reach through their institution's partnership. An organization may have internal policies of its own regarding usage of Claude for Education, and users should refer to their university's policies for guidance on how to use the account.